# Troubleshooting: Claude Says It Has No Up-to-Date Weather Information

**Applies to:** chat applications that call Claude, for example through Amazon Bedrock, without tool use.

**Symptom**

A user types "What's the weather in San Francisco, California?" Instead of a forecast, the reply typically reads: "I'm sorry, but I don't have access to up-to-date weather information."

**Cause**

This is Claude's default behavior when it has no tools. Claude can draw only on the information it was trained on, and live conditions in San Francisco are not part of that. The same gap appears when users ask about recent news.

**Fix**

Add tool use, the feature that connects Claude to external data through your own server. The change starts with the first message of the exchange, known as the initial request. In it, your server sends Claude the user's question together with instructions on how to get extra data. For this symptom, those instructions describe how current weather data can be retrieved.

**Expected behavior after the fix**

- Claude recognizes that the question needs current weather information and asks your server to get it.
- Your server calls a weather API and collects the live data.
- Your server sends that data to Claude.
- Claude combines the fresh data with the user's original question and produces an accurate, current reply.

**If the apology still appears**

Look at what your server sends in the initial request. The question has to be accompanied by the details on retrieving weather data, because those details tell Claude how extra information can be obtained.